A data analyst new to Go has copied the weather example into `main.go` and now has to tell Claude for Desktop what to start. She is about to enter the location of `main.go` itself.

For the Go version of the Model Context Protocol (MCP) weather server tutorial, Claude for Desktop launches a compiled binary, so the code has to be built first. From the project directory, with Go 1.25 or higher installed, she runs:

```bash
go build -o weather .
```

The result is an executable at `./weather`. That file is the MCP server, the program that exposes the `get_forecast` and `get_alerts` tools. In `claude_desktop_config.json`, the `command` value of the server's entry is the absolute path to this binary, for example `/ABSOLUTE/PATH/TO/PARENT/FOLDER/weather/weather` on macOS or Linux. A Windows path ends in `weather.exe`.